Respond automatically is a Claude Tag channel setting that determines whether Claude picks up escalations without being tagged. With it turned off in an escalations channel, an escalation reaches Claude only when someone tags Claude in that escalation's thread. This lasts until the setting is turned back on, which anyone in the channel can do.